An issue in Canopy is supposed to keep a visible record of what happened to it. When it is created, when its status changes and when it gets a different assignee, an entry goes into its Activity tab. Comments on the issue carry a timestamp, display markdown formatting as rendered text, and are marked "edited" once their text has been changed. The comments test scenario in `prompts/canopy/BUILD_PLAN.md`, the Canopy app spec in the archived GitHub repository anthropics/riv2025-long-horizon-coding-agent-demo, checks each of these points.